A command-line deployment tool opens the browser for a Claude account login and listens on the user's machine for the result. Its author hardcoded one port, and the login breaks whenever another program is already using it.

Signing in with Claude (in beta) supports local redirect URIs, and they can cover any port. A desktop or CLI app, of either client type, can receive its callback on `localhost`, `127.0.0.1`, or `[::1]`.

The author registers the redirect URI with an asterisk in place of the port:

```
http://localhost:*/callback
```

At run time the tool picks a free port and sends that real number in `redirect_uri`. If it listens on port 53127, the value is:

```
http://localhost:53127/callback
```

The asterisk is for the registration. The request itself carries the actual port.